In the cold-start interview of Anthropic's ip-legal plugin (claude-for-legal repository), users who work in-house or at a midsize or large firm are asked about their approval chain, and the answers become a formal approver chain for each letter type. The questions differ by setting. A midsize or large firm is asked about partner sign-off thresholds and who approves assertion letters. An in-house user is asked about the approval matrix, who the GC (general counsel) is, and when a matter goes to the business or to outside counsel.